**Q: I put a monthly spend cap on a team's group in our Claude apps gateway, expecting the team to share it. Together they've spent well past that number and nobody got blocked. Why?**

A group cap isn't a shared pot. In the Claude apps gateway, a cap on a group or on the organization is a per-seat default that each member inherits. A $100-per-day cap on the `contractors` group, for instance, lets each contractor spend up to $100 per day individually.

To give a whole group one monthly budget, set a pooled budget instead. Pooled budgets require v2.1.316 or later on each gateway replica, so check every replica's version before relying on one.